The head of technology at a mid-sized law firm was asked to evaluate tools that could let Claude see who at the firm knows whom. He had two questions: was the tool made for firms like his, and would Claude work from current information or an old snapshot?

Introhive's listing in the Claude marketplace speaks to both. The Introhive MCP Server, which connects Claude to relationship data, is purpose-built for professional services firms, a category a law firm falls into. On the second question, Introhive's listing says the server gives Claude real-time access to the firm's collective relationship network, meaning the combined relationships of the firm's people rather than one lawyer's contacts. The real-time description is Introhive's own claim, so he noted it as the vendor's statement when he wrote up his evaluation for the partners.